**`report.html` is rebuilt every round**

`report.html` is the report regenerated after each round of `/claude-api hillclimb` on a Claude-powered app. The report builder produces it, in either its full or its lite form. Regeneration waits until the round's results are verified on disk, which means N×R rows (cases times repetitions) in `vN/results.jsonl` and an existing `vN/summary.json`. The user is then told the score and the path to the report, and only after that is the next change picked.